Google Cloud Marketplace (https://console.cloud.google.com/marketplace) is where setup of Claude Models on Google Cloud (Anthropic managed) begins. Find the listing that carries that exact product name, click **Subscribe**, and finish the purchase flow. Then go back to the listing and click **Manage on Console**, which opens the Claude page in the Google Cloud console. Purchasing requires Marketplace purchase permission on your billing account.